**I look after our Azure side, and a colleague administers our Claude organization. I've made the Key Vault key and granted Anthropic access. What do I hand over so she can finish the setup?**

Send her three values: the vault URI, the key name, and the tenant ID. Those are what the person adding a customer-managed encryption key (CMEK) from Azure Key Vault enters, whether in the Claude Console for Claude Platform or in claude.ai for Claude Enterprise.

The key name is the one you chose when creating the key. You can read the other two from `az keyvault show`, where the vault URI is `properties.vaultUri` and the tenant ID is `properties.tenantId`. The form also has a **Client ID** field, which she should leave empty.